Over one week, an associate at a large firm takes on a new client, checks what else is open, moves between files, wraps up a finished deal, and then does some work tied to no client. Each step has a subcommand of `/commercial-legal:matter-workspace`, from the commercial-legal plugin in Anthropic's claude-for-legal repository. A matter workspace is one client's or engagement's separate context, named by a slug. `new <slug>` creates a workspace, runs a short intake and writes `matter.md`. `list` prints a table of matters with their status and marks the active one. `switch <slug>` sets the active matter. `close <slug>` archives a matter. `none` detaches from any active matter so that work proceeds at practice level only. Those five subcommands are the full set.